Render's official MCP server, which lets AI apps and agents manage Render infrastructure through natural language, can provision both Render Postgres instances and Key Value instances. Its Claude marketplace listing names six tools for them, three for Postgres and three for Key Value:

```
create_postgres
get_postgres
list_postgres_instances
create_key_value
get_key_value
list_key_value
```